Aisha builds a bug-reporting tool for her game studio on the Model Context Protocol (MCP). Testers pick a priority from a short list, and most reports are medium, so she wants that option selected from the start.

MCP elicitation lets a tool request information on demand, and `EnumSchema` describes a choice among fixed values. Under SEP-1034 (created 2025-07-22, Final), it has `type: "string"`, a required `enum: string[]`, optional `title`, `description` and `enumNames?: string[]`, and a newly added optional `default?: string`. In TypeScript:

```typescript
priority: {
  type: "string",
  title: "Priority",
  enum: ["low", "med", "high"],
  enumNames: ["Low", "Medium", "High"],
  default: "med"
}
```

The default must be one of the valid `enum` values. Here `"med"` qualifies, while `"Medium"` does not, because it is absent from `enum`. For authoritative requirements, Aisha should consult the current MCP specification, since SEP-1034 is a historical record.